**Q: Should I build my own database to log every Claude Managed Agents event so I can review a run tomorrow?**

Not for that purpose. The Claude Managed Agents service keeps the event history for each session, and your application can fetch it in full. Events are the messages between your app and the agent, such as user turns, tool results and status updates, and a session is the running agent instance that produces them.

So there are two ways to see them: live through the server-sent events (SSE) stream, or by fetching the stored history. Transcripts persist until you delete them. Claude Managed Agents is in beta and isn't eligible for Zero Data Retention (ZDR), except for self-hosted Managed Agents under Legacy ZDR.